**Q: Am I right that moving to a modern stack is supposed to improve security, partly because it still gets updates?**

Yes, that matches the case for risk reduction in Anthropic's Code Modernization Playbook. The playbook says modern systems incorporate current security practices and receive regular updates from active vendor and open source communities. It goes on to say that adopting the latest security practices and technologies gives better protection to sensitive data and customer information against cyber threats that are growing more sophisticated. Regular updates are therefore one part of the playbook's argument, and building on up-to-date security practices and technologies is the other.